After a long discovery call, a solutions seller at an energy-services company owes the prospect two documents: a slide proposal and a written answer to a formal request for proposal (RFP). Her team has a recorded call, a standard deck design, and a bank of past answers.

Anthropic describes a different product for each document. Claude for PowerPoint builds the proposal in the team's template from three inputs: the Gong transcript of the call, the account brief, and the team's pricing. Claude for Word drafts the RFP response from the team's answer library.

The Word draft comes with tracked changes for review, so she can see the edits before the response goes out. Anthropic presents this pairing as the way to build customer-ready proposals from call notes.